`allowed_domains` and `blocked_domains` on the `web_search` and `web_fetch` tools layer across agents in a Claude Managed Agents multiagent session (beta), and layering never widens access. A roster agent, one the coordinator can delegate to, is bound by three sets of lists: its own, those of every agent that called it, and the coordinator's current ones. Allow-lists intersect, while block-lists are combined as a union.